**Signing a Zoom RTMS Handshake**

Zoom RTMS delivers audio, video, transcript, chat and screen share data to a developer's server over two kinds of WebSocket. The signaling socket is the control plane, handling authentication and session control, while the media socket is the data plane that carries the content. The RTMS connection architecture guide in the partner-built Zoom plugin (in the GitHub repository anthropics/knowledge-work-plugins) states that each of these sockets opens with a handshake needing an HMAC-SHA256 signature. Signing is therefore required for the media handshake as well as for the signaling handshake.

An HMAC is a keyed hash: a message is hashed together with a secret key. For RTMS, the message is three values joined by commas, namely the client ID, the identifier of the meeting or session, and the stream ID. The client secret serves as the key, and the digest is written out in hexadecimal:

```javascript
const message = `${clientId},${idValue},${streamId}`;
const signature = crypto.createHmac('sha256', clientSecret)
  .update(message)
  .digest('hex');
```

These four inputs come from two places. The app's own credentials supply `clientId` and `clientSecret`. In a General App they are the OAuth Client ID and the OAuth Client Secret; in a Video SDK App they are the SDK Key and the SDK Secret.

The webhook payload supplies the other two. Its `rtms_stream_id` field gives `streamId`, and the same payload carries the meeting UUID or session ID that fills `idValue`. The secret is used only as the HMAC key and is not one of the three values in the message.